A district literacy coordinator supports classrooms from kindergarten through twelfth grade and wonders whether a closing check for a six-year-old should resemble one for a senior. Anthropic's `k12-lesson-plan-creation` skill (GitHub repository anthropics/k12-teacher-skills) treats them differently. Its English language arts reference sets the format of the exit ticket, the one-item check that ends a lesson, by grade band.

K-2 phonics lessons close with word-reading plus word-spelling. K-2 comprehension lessons use an oral or simple written check. Grades 3-12 get a text-dependent question that requires evidence. Grades 6-12 have an alternative: a self-assessment in which students return to the quick-write from the Launch, the lesson's opening phase. In the typical 6–8 arc, students are asked how their thinking has changed and what evidence they would cite now. That alternative is listed only for grades 6-12.